Suppose you already have the address of an article and want Claude to read it, or you want Claude to track down sources on a topic. Operating a browser of your own through Claude Platform's browser use tool is heavier than either job requires. Lighter options exist that the API executes on your behalf, leaving your application with no browser to run. These server tools are the web fetch tool and the web search tool.